`dossier.md` and `dossier.csv` are outputs of a Binder Gauntlet run (anthropics/life-sciences repository). Together they provide the binder-gauntlet skill's validation dossier plus one row per design and per control, keyed by sequence so that the table joins to `designs.csv`, the design table. The format is defined in the skill's `references/dossier-template.md`. The run also writes `controls/reference-points.md`, which holds the control sequences' scores through the same screen. Part 3 of `rubric.md` asks for that table.